**Will our policy engine's deny rules survive 0.20.0?**

*We replaced the built-in roles in self-hosted Claude Managed Agents with our own authorization service. I assume that if action names change in 0.20.0, the worst case is people getting locked out.*

The reverse can happen, without any warning: people can gain access. Release 0.20.0 renames some actions and splits others into narrower ones, and a rule that denies an old name doesn't deny its replacement.

Update your authorization service (also called a policy engine) before you upgrade the servers. Add the new action names to your rules and grants. To find the table of names, search the documentation in the new release's archive for `authorizer@v1`.

Don't remove the old names yet. The old release still uses them, so they should stay for as long as a rollback is possible.